**What are the warning signs that a diagonal placement is a bad construction?**

The math-olympiad skill, from the math-olympiad plugin in anthropics/claude-plugins-official, gives a specific trigger in its "Construction Patterns" reference. Be suspicious when a problem asks you to maximize the size of something, such as tiles, intervals or independent sets, subject to a one-per-row/one-per-column constraint. The skill's reasoning is geometric. With the symmetric placement, of which the diagonal is one example, the forbidden region becomes a contiguous band, and only thin slivers are left over. If the forbidden positions are spread out instead, fat windows remain. This advice belongs to the pattern that the skill calls "spread vs cluster".